**Briefing: the Ideals plugin in the Claude marketplace**

Ideals appears in the Claude marketplace as a plugin, at claude.com/marketplace/plugins/vdr-ideals. Its one-line summary is "Search, manage, and update your Ideals project from Claude." The listing includes an "Add to Claude" link and the names of the tools that the plugin provides.

The listing's description says that users can run their Ideals data room from Claude, and it names four kinds of work, followed by "and more":

- building project structures
- managing users
- searching and summarising documents
- tracking project activity

All of this, the listing states, happens through natural conversation and without switching tools. The same sentence promises "no compromises on security." That phrase is the listing's own claim about the plugin.

Among the listed tools are two pairs. The first pair concerns questions: `ask_question` and `answer_question`. The second pair concerns activity logs, with `get_activity_logs` and `export_activity_logs`. By their names, the log tools correspond to the advertised ability to track project activity, one beginning with the verb "get" and the other with "export." The question tools are not mentioned individually in the description, which leaves further capabilities to its closing "and more."